`--basic-credential-class <names...>` is a flag of `srt-proxy`, the standalone HTTP proxy in Anthropic's Sandbox Runtime (srt). It lists the credential classes that the proxy sends as HTTP Basic, and the values of those classes are the base64 of `user:password`. Any class not listed is sent as a bearer token, with one exception: the `github` class going to `github.com`.

```sh
srt-proxy --lifeline-fd 3 --listen-fd 4 --decider-fd 5 --ca-fd 6 \
  --basic-credential-class <names...>
```